**Showing the model instead of telling it**

Sometimes a model is guided better by seeing a task done than by reading further instructions about it. If eval transcripts for a Claude app suggest this is the case, the round's edit can be something concrete: an example worked through to the end, a piece of code, or a small script that helps with the job. Added instruction text is only one possible form of fix. The `/claude-api hillclimb` workflow for iterating against a fixed eval permits these non-prose changes by default, as long as the user has no objection.